**Q: Connector name and host for the MakeBox CRM plugin?**

The connector is named Makebox Crm, and it connects to `mcp.makebox.ai`. It is included in AI CRM by MakeBox, a plugin in the Claude marketplace for working with an authorized customer relationship management (CRM) location through MakeBox MCP. The capitalization differs between the two names: the plugin's title writes "MakeBox" and "CRM", while the connector is listed as "Makebox Crm". The same plugin also includes components such as ai-crm-setup, which guides a user through connecting an existing compatible CRM location to MakeBox MCP.